Before a self-hosted Claude Managed Agents server can sign short-lived tokens for its agents, it needs a private key: RSA, 2048 bits, stored in a directory created with mode `700`. Two commands at the top of the extracted archive produce it:

```bash
mkdir -m 700 agent-identity
openssl genpkey -algorithm RSA -pkeyopt rsa_keygen_bits:2048 -out agent-identity/signing-key.pem
```

The file they write, `agent-identity/signing-key.pem`, is the agent identity signing key. Be careful when redoing a setup. A repeat of key creation and of publishing the public keys can replace this file and publish a different key, and MCP servers or gateways then reject tokens from your servers.